Beyond meeting and webinar reports, `report:read:admin` is the classic Zoom OAuth scope associated with ten further report APIs. As listed in the Zoom plugin's scopes reference (anthropics/knowledge-work-plugins), they are the daily usage report, active or inactive host reports, the sign-in/sign-out activity report, the operation logs report, telephone reports, the cloud recording usage report, the remote support report, upcoming events reports, billing reports and billing invoice reports.